The resumption token of Resumable Messages provides the same credit as a fallback credit token when a refused Claude request is retried on another model. Fallback credit is the Messages API beta that lowers the cost of that retry. For requests using Resumable Messages, the resumption token is the one to retry with. A request that turns on `resumption` can't send `fallback_credit_token`, and its refusals return `null` in that field.